A missing-branch report in place of your script's own error text has a specific trigger in Claude Code self-hosted environments (public beta, Team and Enterprise plans). It happens when the `checkout` lifecycle hook, which stands in for the runner's clone and fetch, fails for a repository that the session pushes results to. The runner swaps the usual stderr tail for the missing-branch report whenever about the final 4 KB of the hook's stderr contains git's `couldn't find remote ref`.